**Classifier refusals in Managed Agents: which cloud platforms?**

Apart from the Claude API itself, only Claude Platform on AWS lists Managed Agents support for classifier refusals, and that support is in beta. A classifier refusal is what results when one of the safety checks on requests and responses declines a request.

For every other cloud option, the Messages API is the only API listed for this feature:

- Amazon Bedrock
- Amazon Bedrock (bedrock-runtime)
- Claude Models on Google Cloud (Anthropic managed)
- Claude Models on Google Cloud (Google managed)
- Microsoft Foundry (hosted on Anthropic)
- Microsoft Foundry (hosted on Azure)

Be careful with the AWS names: Claude Platform on AWS is a separate platform from the two Amazon Bedrock ones, and its Managed Agents beta listing has no Bedrock counterpart.